**"Claude Code does not support this model" on a pinned fleet**

Requests for a model get rejected by the server when self-hosted runners run a Claude Code version older than the model requires, such as anything below v2.1.354 for the 5.6 models. The message reads "Claude Code does not support this model" and states the minimum version needed. Checking model support first is the precondition for pinning, which is done by building a fixed version into the image or, on a bare host, installing one version with auto-updates disabled. Self-hosted environments are in public beta on Team and Enterprise plans.